**The dbt plugin for Claude: an overview**

The Claude marketplace lists a plugin called dbt, at claude.com/marketplace/plugins/dbt. Its one-line description reads "Explore, query, and build with dbt projects", and the page carries an "Add to Claude" link. The plugin lets people discover, query, run and manage their dbt projects directly from Claude.

The listing breaks that broad promise into three concrete activities. The first is browsing: a user can look through a project's models, its sources and its lineage. The second is querying metrics from the dbt semantic layer. The third is triggering jobs on the dbt platform. Browsing and querying bring information back into the conversation with Claude, while triggering a job starts work on the platform itself.

The listing also states what the plugin is for. In its words, the aim is to "Make dbt a native part of your AI workflow that helps you understand your project, ship changes, and answer questions from your data faster, with full context and less friction." That sentence is the listing's own claim about the benefit, and it names three outcomes: understanding the project, shipping changes and answering questions from data. The outcomes can be read alongside the three activities, with browsing models, sources and lineage suited to understanding a project, and metric queries suited to answering data questions.